Which surface suits a Skill whose scripts must contact an outside service? The Claude API rules it out by blocking network use, and claude.ai makes it depend on user or admin settings. One surface treats the Skill like any other local program, giving it whatever network access software on the user's machine has. That surface is Claude Code, where Agent Skills, the packaged instructions and resources that Claude uses automatically when relevant, run with full network access.